**Q: New rep here. The Common Room plugin seems to have a call prep skill and a weekly one. How are they different?**

They differ in scope. In the Common Room plugin for Claude, `call-prep` handles a particular call. It produces a company snapshot, a profile of each attendee, signal highlights, tailored talking points, likely objections and a recommended call outcome, and it prioritizes Gong/call recording activity. After the call, it logs activities, an account note and role tags, working from the transcript or from your notes.

The `weekly-prep-brief` skill looks across your week. It covers every external call in the next 7 days, giving a company snapshot, attendee profiles, signals and recommended objectives for each meeting.